**Q: I pass my own -D proxy flags to java. Those should still take priority when I run under srt, right? Anything else that changes?**

Right. Anthropic Sandbox Runtime (srt) configures JVM proxying on macOS and Linux with a Java agent injected via `JAVA_TOOL_OPTIONS`, and explicit `-D` proxy properties on the JVM command line still win. An inherited `JAVA_TOOL_OPTIONS` is also preserved, unless it is a denied credential env var. Two side effects come with the agent. Every JVM prints a `Picked up JAVA_TOOL_OPTIONS: …` line to stderr. A jlink'd runtime built without the `java.instrument` module cannot load agents and refuses to start under the sandbox, so for such a tool you must unset `JAVA_TOOL_OPTIONS` in the command.